**Every model fails on an older Claude Code with a claude.ai login**

When all models fail with "There's an issue with the selected model" and Claude Code is older than v2.1.206, the login may be the problem. In those releases, a claude.ai login that had expired and couldn't be refreshed anymore surfaced as this model error no matter which model was selected. The command that resolves it on those versions is `/login`.